**Partial output with nowhere to go yet**

A job started by an async tool call prints its first lines, but Claude's reply to the call's opening result was empty and was discarded. The last `user` message already has a result for the call, and the Claude API permits only one per message. The lines can wait for the final result. Alternatively, the application resends the request, lets Claude respond, and then sends them as a late result. Writing them into the existing block is the wrong move, because that block is the first running result, where output doesn't belong.